A content moderation manager is asked whether her staff could help judge machine-written summaries. She is unsure that people who handle content daily belong in a model comparison at all.

At Scribd, Inc., they were central to it. Anthropic's case study says that the team conducted extensive human-led evaluations of AI-generated metadata, meaning the descriptions and similar labels attached to uploaded documents. It relied heavily on the company's content operations department to assess quality. Scribd data scientist John Strenio had identified evaluating the models and prompts as one difficulty of the experimentation phase. The order of concerns is also useful to her. Once Scribd's team had narrowed down its model options, the focus shifted to scaling, throughput and cost. The company ultimately selected Claude.